**Annotated transcript: a user interrupts a build agent on Claude Haiku 5.5**

A release agent runs on Claude Haiku 5.5 through the Claude Messages API. While a build tool is running, two pieces of text arrive. The person types a new request, and the application wants to remind the model of its remaining token budget. The next request's `messages` array looks like this:

```json
[
  { "role": "user", "content": "Build the release and report any warnings." },
  {
    "role": "assistant",
    "content": [{ "type": "tool_use", "id": "toolu_01", "name": "run_build", "input": {} }]
  },
  {
    "role": "user",
    "content": [
      { "type": "tool_result", "tool_use_id": "toolu_01", "content": "Build succeeded, 2 warnings" },
      { "type": "text", "text": "Bump the version number too." }
    ]
  },
  { "role": "system", "content": "The remaining token budget is now 20,000 tokens." }
]
```

**Third message, second block.** These are the person's words. They ride in the same `user` message as the tool output, as a `text` block positioned after the last `tool_result`. On other models that support mid-conversation system messages, such as Claude Opus 5.6, a system message can relay them. Claude Haiku 5.5 and Claude Sonnet 5.5 are the exceptions. Both are trained to resist prompt injection through tool results, so they might take a system message that directly follows a tool result as untrusted and ignore it.

**Fourth message.** The budget note comes from the application, not from the person. On these two models, application notices belong in a system message that follows the `user` message carrying the results and the relayed words.

**The arrangement to avoid.** A single block reading "Bump the version number too. The remaining token budget is now 20,000 tokens." mixes two authors. Never place a notice and the user's words in one block.